Reviewing a teammate's Claude Code plugin, Oleg spotted a field in the manifest that Claude Code doesn't recognize. The plugin loaded anyway, and the validation step had ended with `Validation passed with warnings` and exit code `0`.

The runtime tolerates unrecognized fields and missing metadata, so an ordinary `claude plugin validate` run doesn't fail on them. The `--strict` flag treats warnings as errors, which makes those same findings fail the run. Oleg asks everyone to check a plugin this way before committing it:

```bash
claude plugin validate ./my-plugin --strict
```

With a warning present, the verdict line reads `Validation failed (--strict treats warnings as errors)` and the exit code is `1`. Under `--strict`, exit `0` means that the manifest loads and there are no warnings either.